**The stream iterator as the origin of Python's `ValueError`**

In the Python Claude SDK, the stream iterator raises `ValueError` when the input of an `eager_input_streaming` tool is JSON that cannot be parsed at all. The handler should enclose the entire `with client.messages.stream(...)` block. The beta tool runners surface the same error while iterating, so there the loop is what gets wrapped. Schema validation is still needed, since much malformed input raises nothing.

```python
try:
    with client.messages.stream(...) as stream:
        message = stream.get_final_message()
except ValueError:
    ...  # re-issue the request, with a cap on retries
```